Aisha is adding newer-protocol support to a Model Context Protocol (MCP) server that tracks lab equipment bookings. Her first idea is a configuration switch that tells the server whether to expect old or new clients.

A dual-era server, which supports both modern versions (`2026-07-28` and later) and legacy versions (`2025-11-25` and earlier), selects its behavior from how the client opens. A request carrying modern per-request `_meta` is served statelessly according to revision `2026-07-28`. An `initialize` request selects legacy semantics, as specified by the negotiated legacy protocol version. Those legacy semantics are scoped to the stdio process on stdio and to the session on HTTP. Aisha's server can therefore branch on the opening message itself: modern `_meta` leads to stateless handling, and `initialize` leads to the legacy handshake.